**Aren't Files and Skills still beta in the CLI?**

*My notes say the Files and Skills APIs are beta and tied to dated beta headers. Is that still accurate for `ant`?*

Your notes are outdated. Version 1.25.0 of the Anthropic CLI (`ant`), released 2026-08-19, recorded the Files and Skills APIs as generally available (GA). That release also added the computer use and browser use toolsets.

The beta namespaces changed about a week later. Version 1.28.0 (2026-08-27) switched the beta files and skills namespaces to the GA shapes and dropped their dated beta header pins. If your scripts still go through those beta namespaces, expect the GA shapes from 1.28.0 onward.